**When I search hotels through the Super.com integration for Claude, I get more than prices, and the booking itself happens on Super.com. Correct?**

Correct on both counts. Super.com's listing in the Claude marketplace says that results include hotel ratings, amenities, photos and a direct booking link. The ratings, amenities and photos give you material for comparing one option with another inside Claude, alongside the rates. After you've chosen, the direct booking link is the route to making the reservation on Super.com. In the listing's own words, the results are there "so you can compare options and book with confidence on Super.com."